An Enterprise organization that wants Claude Cowork usage in its own dashboard, next to its Chat and Claude Code numbers, can get all three from one place. Cowork metrics appear in the admin dashboard at Analytics > Cowork, and Cowork analytics can also be retrieved programmatically together with Chat and Claude Code data. The interface that provides them is the Analytics API, which is offered on Claude Enterprise plans.